# Code Review: A Nightly Script That Reads Claude Code Transcripts

The submitted script runs Claude Code non-interactively, then pulls the answer from the transcript, the JSONL file where a session is saved.

```bash
export CLAUDE_CODE_PROJECT_DIR_NAME=nightly.build
claude -p "summarize the failing tests"
tail -n 1 ~/.claude/projects/nightly.build/*.jsonl
```

**Line 1, missing partner variable.** `CLAUDE_CODE_PROJECT_DIR_NAME` (Claude Code v2.1.234 or later) names the project directory, but it has no effect while `CLAUDE_CONFIG_DIR` is unset. Claude Code ignores it in that case, because one fixed name under the default `~/.claude` would merge the transcripts and auto memory of all projects.

**Line 1, invalid value.** The dot rules out `nightly.build`. A valid name has 1-64 letters, digits, hyphens, or underscores and is not a Windows device name such as `con`; anything else falls back to the derived name. Exporting it in the shell is correct. Moving it to a settings file's `env` block would fail, since the variable is read once at startup from the launching shell's environment.

**Line 3, fragile parsing.** A transcript line may be a message, a tool use or result, a record of a request sent to the model, or metadata. That entry format is internal to Claude Code and shifts between versions, so any release can break a direct parser. Use `/export` or a script interface such as `--output-format json`, `claude -p --resume`, hooks, or the Agent SDK.

**Suggested rewrite.** The job needs only the answer:

```bash
claude -p --no-session-persistence --output-format json "summarize the failing tests" | jq -r '.result'
```

`--no-session-persistence` suppresses transcript writes for this single `claude -p` run. To stop writes across interactive, `-p`, and Agent SDK sessions, the `CLAUDE_CODE_SKIP_PROMPT_HISTORY` environment variable is the tool.